A community radio station has two jobs for Claude. Local event listings need pulling from venue websites, and those events then need entering into a broadcast scheduler installed on a studio computer.

The jobs map to different tools on Claude Platform. For the venue sites, the browser use tool fits: Claude navigates to webpages, reads them and interacts with them. For the scheduler, the computer use tool fits: Claude receives screenshots of the desktop and acts with the mouse and keyboard.

Each tool has a matching class, in beta, in the Python and TypeScript SDKs. The browser toolset runs the browser use tool and the computer toolset runs the computer use tool. The station's developer supplies a driver for each, meaning the code that operates the browser in the first job and the desktop in the second.